**`total_cost_usd` in `claude -p` JSON output**

`total_cost_usd` is a field in the response that Claude Code returns for `claude -p --output-format json`. Alongside it comes a per-model cost breakdown, so a script can track spend without consulting the usage dashboard. For a conversation continued with `--continue` or `--resume`, the run reports the total for the whole conversation, including what earlier runs spent. Both figures are client-side estimates and can differ from the actual bill.

```bash
claude -p "Summarize this project" --output-format json | jq '.total_cost_usd'
```